A technical writer is preparing onboarding notes for colleagues who will use Claude on Zoom projects. She has read a four-step summary of how requests get passed between skills, and she needs to know which document is the authoritative one to cite.

The summary she read is "Interview Answer: Routing with zoom-general", a reference file in the partner-built Zoom plugin in the anthropics/knowledge-work-plugins GitHub repository. It labels its four steps a "Short answer" and ends by pointing elsewhere under the heading line "Canonical guidance and handoff structure". The linked document is the Query Routing Playbook:

```markdown
[Query Routing Playbook](query-routing-playbook.md)
```

The short file covers classifying a query in `zoom-general`, routing to the minimum specialized skills, executing in sequence and asking one question when a query is ambiguous. For the canonical routing guidance and the handoff structure, her notes should cite `query-routing-playbook.md`.